An administrator of a Claude Enterprise organization who wants an inventory of its Plugins can get it from one endpoint. That inventory includes Plugins held in the organization's own plugin marketplaces as well as Plugins in members' personal plugin marketplaces, and the most recently created entries appear at the top. The Claude API call that produces it is List Plugins, sent as `GET /v1/organizations/plugins`. It is unavailable when HIPAA readiness is enabled, and also unavailable to Claude Platform (Claude Console) organizations.